**Reader question.** I inherited a dev machine setup and have no idea what the `ant` tool (the Claude Platform CLI) has configured. Before I touch anything, how can I look around read-only?

**Response.** Two `ant profile` subcommands inspect profile state. A profile is the name under which the CLI stores a sign-in. Start with the list, then read the one you care about by name:

```bash
ant profile list
ant profile get --profile other-ws
```

`list` shows the profiles, and `get --profile other-ws` reads the profile named `other-ws`. To learn which profile, credential source and workspace are currently in effect, run `ant auth status` and read the rows marked `(active)`.